`freshness_category: stable` should be used rarely, according to the freshness guide in the legal-builder-hub plugin from Anthropic's claude-for-legal repository. It fits skills that bundle the text of a doctrine, such as the elements of promissory estoppel, or the structure of a framework, such as the shape of the FRCP discovery timeline. A skill bundling specific rule text, thresholds, forms or procedural deadlines is not stable even if the underlying doctrine is, because the bundled artifact is what goes stale. If in doubt, it is not stable.

```yaml
freshness_category: stable
```